**Q: I subclassed `IMeetingServiceEvent` and overrode only the callbacks I care about. That should be enough, so why do I get "invalid new-expression of abstract class type"?**

A: Overriding only some of them isn't enough. Event listener interfaces in the Zoom Meeting SDK for Linux, such as `IMeetingServiceEvent` and `IMeetingParticipantsCtrlEvent`, have many pure virtual methods. The Linux Meeting SDK guide in the Zoom plugin for Claude says you must implement all of them, even with empty bodies, or compilation fails with that error. Check the SDK headers for the complete list and add an empty override for each method you don't need. The guide also notes that specific methods and types may vary by SDK version.